**`CLAUDE_PLUGIN_OPTION_<KEY>` in Claude Code plugin hooks**

`CLAUDE_PLUGIN_OPTION_<KEY>` is an environment variable that Claude Code exports to a plugin's hook processes for every `userConfig` option, the values the plugin prompts the user for. `<KEY>` is the option's key in uppercase. For an option named `api_token`, a shell-form hook (one whose command is passed to a shell) reads:

```bash
$CLAUDE_PLUGIN_OPTION_API_TOKEN
```

Monitor processes and an MCP `headersHelper` don't receive these variables.